The pre-switch upgrade test for a newer Claude model has five steps. First, find out whether the new model has data retention requirements. Second, work through its migration guide, since changing only the model ID can cause errors. Third, audit your prompts against the new model. Fourth, sweep effort, the parameter that governs thinking, tool calling, and self-verification, because the default level and how much the model thinks at each level can differ from your current model. Fifth, set its score and cost per completed task beside those of the model you run today.